When Inês, a product designer, hands off a new checkout flow, the engineers brief their coding agents separately, and the product manager's notes live somewhere else again. Details get lost between the three roles. She would like everyone, agents included, to see the same background.

Grok Build, the AI coding platform listed on Claude Marketplace, has a feature for this called Projects. Its listing describes Projects as a multi-agent, multi-teammate workspace, meaning that several agents and several people take part in it. Projects gives engineers, PMs and designers one shared space and one shared context in which to build side by side with agents. For the checkout flow, Inês, the product manager and the engineers would all work in that same space, together with the agents.